**Claude Sonnet 5.5 in Claude Code**

Claude Sonnet 5.5 is the model that Claude Code, Anthropic's agentic coding tool, added in version 2.1.284. Its model ID is `claude-sonnet-5-5`. With that release it became the default Sonnet model on the Anthropic API. The changelog lists a 1M context and a price of $2/$10 per Mtok (million tokens), with cache reads at $0.20/Mtok. That cache-read figure belongs to Sonnet 5.5 specifically, since the price of a cache read differs from one model to another.